`write:project_tags` is the scope that an Enterprise Admin API key needs for `POST` requests to the project tag endpoints, and `read:project_tags` is its counterpart for `GET` requests. These beta endpoints manage the labels that Claude Enterprise organizations put on claude.ai projects to group usage and cost. A scope can't be added to an Admin API key later, so request each one that your integration needs when the key is created.